Follow-up prompts in a Claude Cowork conversation can add more economic context to a chart Claude has already built. The user asks for additional indicators, Claude pulls them from FRED, and the existing chart is updated to show all of them. An example prompt: "Add unemployment rate and consumer confidence to the comparison. Update the chart to show all four indicators against our revenue growth."